Several tasks in the TRES Finance plugin for Claude Code sit close to invoice matching but belong elsewhere. A user who needs an ERP connection set up is served by tres-settings-management. Someone who wants an explorer link brought into the ledger needs tres-explorer-tx-to-ledger, and a general explanation of a transaction is the job of tres-tx-story. These three redirections are written into the description of tres-invoice-bill-matching, the skill that closes ERP invoices and bills against blockchain transactions.